**Q: I'm new to this. Why does Spotify care so much about getting ideas live quickly, and did that start with AI agents?**

It predates them. Niklas Gustavsson, Chief Architect and VP of Engineering at Spotify, told Anthropic's Boris Cherny in an Office Hours interview that Spotify has optimized for this for as long as the company has existed. The goal is for a developer to take an idea and ship it into production as quickly as possible. Spotify has lots of ideas that it wants to validate and explore, and the feedback may come from internal users or from external ones. In both cases, Gustavsson said, Spotify found that faster iteration led it to build better products and ship them to users faster. He called quick validation "super important" and added that agents are certainly part of that loop.